A block entry in a Claude Tag Bundle is a domain entry whose action is `{"type": "block"}`. In an Anthropic-hosted environment, Agent Proxy checks Bundles level by level, beginning with the Slack channel, and stops at the first level with a match. If a block entry matches there, the request is refused, even when an allow entry or a credential at the same level matches too. When only an allow entry or a credential matches, the request goes through. Claude Enterprise organizations manage these entries with the beta Claude Tag API.